Gambit Robotics' kitchen device can check prep work as well as coach cooking. Users can show it something they have prepared, such as chopped vegetables, and Claude evaluates whether they are ready for the next step. According to Anthropic's case study on the company, the system also personalizes recipes over time to match how a user actually cooks.